Staff at a furniture retailer sign in with their company accounts to use a showroom-layout agent. Its developer is about to build a side table linking each answer to the conversation and employee behind it, so that strange layouts can be debugged.

Self-hosted Claude Managed Agents already keeps that link. The server stores a record of each model reply, for 45 days by default, and an administrator can use it to find the session and the people behind a reply. The record survives even after the session is deleted.

It won't show what was said, because it holds no conversation content. It contains IDs and, when single sign-on is used, people's identifiers, which can be email addresses. Setting `store.model_request_retention_days` to `0` stops and deletes these records, after which the server can't find the session behind a reply.